**I thought "Approve and post" only sends the message once. Why is Claude now listed as a member of that channel?**

The button does two things when Claude isn't already in the channel. If Claude Tag drafts a message in your direct message for a public Slack channel it isn't a member of, selecting **Approve and post** makes Claude post the message in the channel you named and also join that channel.

Slack's audit log records that join as the Claude app with no inviter, because Claude uses its own `channels:join` permission and your approval isn't visible in the log. If Claude shouldn't stay in the channel, remove it with `/remove @Claude`.